The nCino MCP is a connector listed in the Claude marketplace that links Claude to an nCino environment. MCP stands for Model Context Protocol, the open protocol that the connector is built on. Its intended users are nCino administrators, who use it to manage and troubleshoot their nCino configuration by talking with Claude rather than by clicking through the console.